"No hedging, no padding" is a rule in the report spec of the Claude Security plugin for Claude Code. It tells the report writer not to soften a real finding to be polite about the code and not to inflate a nit to look thorough. The spec treats "No findings" as a complete report, and holds that writing it well, stating what was covered and what was not, is more valuable than a page of maybes.